A security lead at a shipping firm reads the list of things Claude can't do in Chat in Claude Desktop on third-party (3P), such as running code on the host or getting folder grants. She has two questions: are the buttons merely hidden, and do the limits cover the plugins that staff use?

The first answer is that the app enforces these restrictions on Claude itself, not only in the UI. For instance, folder grants to a Chat conversation are refused even when requested through internal interfaces.

The second answer carries an exception. Some restrictions don't apply to a plugin that the conversation loads, because the plugin's hooks and mods run on the device as the user. When she reviews a plugin, she should not assume that all of Chat's limits contain its hooks and mods.